**Finding the prompt a Managed Agents workflow gave to a thread**

In Claude Managed Agents (beta), the primary thread's agent can write a program, called a workflow, that the server executes and that prompts the run's threads. To see what a run thread was asked, look at the earliest message it received. The sender name is absent, with `from_agent_name` left unset, while `from_session_thread_id` points to the primary thread. Avoid extracting data from the wording, because its text isn't guaranteed. This prompt is the thread's first `agent.thread_message_received` event.